Browsing the memory versions of a Claude Managed Agents memory store on Claude Platform on AWS uses `GET /v1/memory_stores/{id}/memory_versions` and `GET /v1/memory_stores/{id}/memory_versions/{id}`. No action is dedicated to versions. These reads, like `GET` on the store and on its `/memories` and `/memories/{id}` routes, fall under `GetMemoryStore`. By contrast, creating a store (`POST /v1/memory_stores`), listing stores (`GET /v1/memory_stores`), archiving one (`POST /v1/memory_stores/{id}/archive`) and deleting one (`DELETE /v1/memory_stores/{id}`) have single-route IAM actions: `CreateMemoryStore`, `ListMemoryStores`, `ArchiveMemoryStore` and `DeleteMemoryStore`. CloudTrail files every memory store request under Data events.